**Q: I've run both privacy and AI governance programs for years, and they overlap heavily. I assume the claude-for-legal AI governance and privacy setup interviews get combined into one session when I install both plugins?**

They are meant to stay separate. The cold-start-interview skill of Anthropic's AI Governance plugin (ai-governance-legal) tells Claude not to merge its interview with the privacy plugin's interview. If both plugins are being set up, Claude is to run the two interviews sequentially. The skill agrees with you that the overlap is real, and it names PIAs (privacy impact assessments), vendor assessments and policy frameworks as shared ground. Its reason for keeping them apart is that the orientation is different enough that running them together loses sharpness.